**Q: I've just been asked to draft the part of our protocol about unanticipated problem reports, and I honestly don't know who receives one or what it should contain. Does the NIH/FDA template in Anthropic's clinical-trial-protocol skill spell it out?**

It offers customizable example text in Section 8.4.2. The investigator reports unanticipated problems (UPs) to the reviewing Institutional Review Board (IRB) and to the Data Coordinating Center (DCC)/lead principal investigator (PI). The report has four parts:

- Protocol identifying information: title and number, the PI's name, and the IRB project number.
- A detailed description of the event, incident, experience, or outcome.
- An explanation of the basis for determining that it represents a UP.
- A description of any protocol changes or other corrective actions taken or proposed in response.